**Okay, I've added the Asana server to Claude Code and nothing dramatic happened. How do I sign in, and how can I tell it's really working?**

Signing in happens on first use. The first time you use Asana's V2 MCP server, Claude Code opens your browser for Asana consent, and you approve it there.

The Asana plugin's `/asana-setup` command then gives two checks. First, run `/mcp` in Claude Code and confirm that `asana` shows as **connected**; `asana` is the name given to the server in the `claude mcp add` command. Second, test the connection with a real request by asking "list my Asana workspaces".